The release checklist at a parcel-locker company has one line for upgrades: sync the chart and watch the pods restart. The team uses it for the software that links claude.ai to its locker-status MCP server, and the checklist is missing a step.

That software is the stack of an MCP tunnel in Claude Enterprise. Anthropic's release workflow signs three things in each release: the Helm chart, the `tunnel-gateway` image (the proxy), and the `tunnel-client` image. Helm doesn't check those signatures, and neither Argo CD nor Docker does. A clean sync therefore says nothing about who published the artifacts.

The engineer adds a line above the sync: check the signatures with cosign 3 or later. It applies to the first install and to every upgrade afterward, so a check from the previous release doesn't cover the next one.